**Q: Is Claude API fast mode just routing me to a smaller, weaker model?**

No. Fast mode, set with the `speed` field on a request, runs the same model. You pay for the speed in dollars and give up no capability.

That is why it comes first among the tradeoff latency levers, the group that exchanges dollars, capability or answers for seconds. The others include effort, model choice and turning thinking off. A lower effort level, for instance, trades some capability for fewer tokens.

Read the fast mode documentation for availability, pricing and restrictions before using it, and measure it on your own workload. It still needs your eval, and its cost counts against your cost limit.